**`histchars`, `INPUTRC`, and `HISTFILE` for a worker's `bash` tool**

`histchars`, `INPUTRC`, and `HISTFILE` configure the shell behind the `bash` tool of a worker for a self-hosted Claude Managed Agents server, so that each command runs as the agent wrote it. With `histchars=`, the shell doesn't treat `!` as a history reference. With `HISTFILE=/dev/null`, it neither reads nor writes a history file. `INPUTRC` names a file that turns off completion, which would otherwise consume each tab character in a command:

```text
$include /etc/inputrc
set disable-completion on
```

Keep that file out of the working directory, where the agent's file tools could rewrite it.